**`stop_details` on idles, including `requires_action` ones**

`stop_details` on a `session.status_idle` event is where a Claude Managed Agents session with async tools reports a refusal, with `type` equal to `refusal`. No other event reports it, so inspect every idle, even one whose stop reason is `requires_action`, and read `session.error` events as well. Scripts can stay open after the agent stops and the idle might never come; a quiet `running` session can need a `user.message` or a `user.interrupt`. In Python:

```python
if event.type == "session.status_idle":
    if event.stop_details and event.stop_details.type == "refusal":
        print("The agent refused")
```